Two addresses matter when working with Zoom's video management endpoints. Requests are built on `https://api.zoom.us/v2`, and the canonical OpenAPI definition in JSON is published at https://developers.zoom.us/api-hub/video-management/methods/endpoints.json. Both addresses are given for the Zoom Video Management API by `video-management.md`, the reference file in the rest-api skill of the partner-built Zoom plugin for Claude.